**Q: What's the polite way for my MCP server to end open subscriptions when it shuts down?**

Answer the original request before closing. According to the Model Context Protocol (MCP) specification version 2026-07-28, a server that ends a subscription on its own initiative SHOULD respond to the long-lived `subscriptions/listen` request with a successful completion result and then close the stream. For a request with `"id": 1`:

```json
{
  "jsonrpc": "2.0",
  "id": 1,
  "result": {
    "resultType": "complete",
    "_meta": {
      "io.modelcontextprotocol/subscriptionId": 1
    }
  }
}
```

The result holds only the standard result fields and subscription metadata, with no method-specific data. Its `io.modelcontextprotocol/subscriptionId` matches the `id` of the listen request.